**Forcing or forbidding tool use in MCP sampling**

A Model Context Protocol (MCP) sampling request can oblige the model to call at least one tool before it completes, or bar it from calling any. The value `"required"` sets the first rule and `"none"` sets the second:

```json
{ "mode": "required" }
```

Leaving the setting out gives `"auto"`, under which the choice is the model's. These three values belong to the optional `mode` field of `ToolChoice`, which protocol version 2026-07-28 deprecated under SEP-2577 and which the specification retains for twelve months at minimum.